A QA tester is setting up Anthropic's computer-use-best-practices demo, from the claude-quickstarts repository, in a fresh macOS virtual machine. She has not yet granted the system permissions for controlling the desktop and wonders whether she must do that before trying anything.

The demo has a preflight, a check of macOS permissions, that can be run non-fatally:

```bash
python -c "from computer_use.preflight import check_and_warn; check_and_warn(require=False)"
```

The demo's `first-run` skill, which instructs Claude on guiding a first run, has Claude run this command and explain any warnings. These permissions are needed only for the desktop `computer` tool. The skill's first task is browser-only and does not use that tool, so it is fine to continue without the permissions for now.